# Review comments on a migration plan: report agent to a self-hosted sandbox

A team uses Claude Managed Agents (beta) on the Claude API to build weekly reports. The agent's bash tool now has to query an internal service that isn't publicly routable, so the team proposes leaving its cloud environment for a self-hosted sandbox, where a worker program on their own machines executes bash and file tool calls. The reviewer commented on four lines of the plan.

> Step 1: Define a second agent for the self-hosted setup.

A second agent isn't needed. Keep the one you have, create a `self_hosted` environment, and put the new environment's ID into new sessions and deployments.

> Step 2: Keep attaching the data export as a `file` resource and the templates repo as a `github_repository` resource.

Neither session resource exists outside a cloud environment. The plan needs a step in which we stage the export ourselves, and another in which we mount the GitHub repository ourselves, since both are now our responsibility.

> Step 3: No image work. The agent's scripts already run fine.

They run today because a cloud sandbox has runtimes and packages preinstalled. A self-hosted sandbox holds only what our worker provides. Please list every language and package that the scripts call, and make sure the worker supplies them.

> Step 4: The service token stays in the vault as an environment variable credential.

Environment variable credentials in vaults are among the cloud environment features that we give up by self-hosting. The plan can't rely on that credential reaching the sandbox, so this step has to be rewritten before approval.